A build engineer named Ingrid is preparing a forked coding agent for colleagues. She wants a forgotten setting to stop the build with a clear message instead of falling back to somebody else's account.

For Anthropic's archived riv2025-long-horizon-coding-agent-demo repository, LEARNINGS.md recommends removing the Makefile's account-specific defaults, since new deployers who forget to override them silently get wrong values. It suggests two steps. First, replace each default with an empty string or a sentinel (a marker value) like `REQUIRED_OVERRIDE`, so that `make` fails loudly when the variable is not set. Second, add a `check-config` target that validates all required variables before the sensitive targets `launch`, `update-runtime-env` and `reset` run.

Its example pattern raises an error that tells the deployer what to do:

```makefile
AGENT_RUNTIME_ID ?= $(error Set AGENT_RUNTIME_ID in your environment or Makefile.local)
```